To have documentation analyzed with no chance of an accidental edit, a Claude Agent SDK developer can delegate the review to a separate agent instance that holds only the Read and Grep tools. Narrowing the tool set lowers the risk of unintended actions. This benefit of subagents is called tool restrictions, and the TypeScript entry below for the `agents` option applies it to a subagent named `doc-reviewer`.

```typescript
agents: {
  "doc-reviewer": {
    description: "Reviews documentation files.",
    prompt: "You are a documentation reviewer.",
    tools: ["Read", "Grep"]
  }
}
```